Claude Cowork, Anthropic's agentic feature for multi-step knowledge work on paid plans, handles file and document management. Given a request like "Organize my Downloads folder by type and date," Claude can sort hundreds of files into categorized folders. It can also batch rename files to a consistent pattern, such as YYYY-MM-DD formatting, and create a formatted expense report from receipts dropped in a folder. Claude can only read and write files in folders you have connected.